Sometimes the best Claude tier in a cost search's grid fails the eval at low effort and passes only at settings priced close to the frontier tier that sits above the grid. Before stopping, the search then runs that frontier tier at low effort, estimating its cost from effort-matched token usage. A tier screened out by mistake as not cost-plausible has this route back and no other. The condition that sets off this single upward move in the model × effort walk is the extension trigger.